**Questions and answers: Canopy's features and what supports them**

*What is Canopy?*
It is a JIRA-like project management application that the coding agent in Anthropic's archived `riv2025-long-horizon-coding-agent-demo` repository is told to build. The specification, `prompts/canopy/BUILD_PLAN.md`, lists issues, sprints, Kanban boards, epics, dashboards and filtering.

*What makes the Kanban boards draggable?*
The plan names `@dnd-kit/core` v6.3.1 together with `@dnd-kit/sortable`.

*How is progress shown?*
Users view it through dashboards and reports. Recharts v3.5 is the library chosen for burndown, velocity and pie charts.

*Which smaller libraries are named?*
There are four: React Markdown for rich text descriptions, date-fns v4 for dates, uuid v11 for identifiers and Lucide React for icons.

*What look does the plan ask for?*
The interface should feel professional and polished. Its color palette should be forest-inspired, distinctive, and free of typical AI-generated aesthetics.

*Where do projects, issues, sprints and users live?*
They share one DynamoDB table with composite keys. A partition key takes one of the forms `PROJ#{projectId}`, `ISSUE#{issueId}`, `SPRINT#{sprintId}` or `USER#{userId}`. A sort key is `METADATA`, `ISSUE#{issueId}`, `COMMENT#{commentId}` or `ACTIVITY#{timestamp}`.

*How are queries by sprint, assignee or status served?*
Three global secondary indexes cover them. Sprint queries use GSI3, partitioned on `sprintId` and sorted on `sortOrder`. Assignee queries use GSI2, partitioned on `assigneeId` and sorted on `updatedAt`. Queries by project and status use GSI1, partitioned on `projectId` and sorted on `status#sortOrder`.